Measurement decides this one. Imagine a brief, routine Claude call that already runs at `low` effort and, when timed, still misses its speed target. That evidence justifies the next step, which saves further time and tokens by dropping Claude's reasoning before the answer. A multi-step task is a poor candidate, because its quality falls without that reasoning. The step in question is turning off thinking, available on the Messages API for models that allow it.